**Can I just put `latest` as the version when downloading a plugin zip?**

No. The Download Plugin Version Archive endpoint in Anthropic's Plugins API (Claude Enterprise organizations only) does not accept `latest` for its `version` path parameter. The request is `GET /v1/organizations/plugins/{plugin_id}/versions/{version}/content`, and both placeholders take real IDs. For `plugin_id`, supply the Plugin's ID, which begins with `plugin_`. For `version`, supply the ID of the specific Plugin Version, which begins with `pluginver_`. To download the newest version, you need its `pluginver_` ID in hand before making the call.